**Briefing: the Smartsheet MCP Connector for Claude**

**What it is.** The Smartsheet MCP Connector for Claude links the Smartsheet work management platform to Claude through MCP (Model Context Protocol). From inside a Claude conversation, a user can view, create and manage Smartsheet work. The connector supports 36+ operations.

**Which model runs it.** Claude Sonnet powers the connector as well as the new AI features within Smartsheet. The company evaluates models one use case at a time. When it tested multiple providers for its customer-facing surfaces, it judged Claude's output quality the strongest for conversational, action-oriented work.

**Early adoption.** The connector launched in March 2026. According to the Smartsheet case study on claude.com, 1,400+ organizations used it in the first 30 days, and it received 1.76 million tool calls in that period.

**How people used it.** Two patterns appear in Smartsheet's figures. First, users found 27 distinct capabilities through natural conversation alone, with zero documentation or training. Second, 48% of all connector usage went beyond querying existing data, as users created sheets, updated rows and flagged risks through Claude. Drew Garner, SVP of AI & Data Platform at Smartsheet, said of that second pattern: "That's not chat. That's execution."

**Cost and speed on the API side.** Smartsheet also reported results for prompt caching, which reuses prompt content that has already been processed. These figures cover its API integration as a whole rather than the connector alone. Operational costs fell by 60% and response latency improved by 20%. Cache hit rates reached 70% overall and 90% on follow-up queries.